# Hold mode or tap mode: choosing how to dictate in the Claude Code CLI

Claude Code's voice dictation offers two modes. Hold mode, the default, records while you hold `Space`. Tap mode (`/voice tap`) switches recording on with one keypress and, after you speak, sends the prompt with another. These questions separate them.

**Do you want recording to begin at once?** Pick tap mode. It skips the warmup that holding `Space` involves.

**Will you talk for a while?** Tap mode suits this because the key doesn't have to stay down. It has ceilings, though. A recording ends by itself after 60 seconds without recognized words or at 10 minutes in total, and it also ends when you send or edit the prompt.

**Do you want to speak into a half-typed message?** Hold mode fits better, since it inserts the transcript at the cursor wherever that is. In tap mode the first tap starts recording when the prompt input is empty, so `Space` goes on typing spaces while you write. The exception is resuming a tap-mode recording that stopped by itself.

**Should the prompt be sent without pressing `Enter`?** Tap mode submits transcripts of at least three words. Hold mode waits for `Enter` unless the `voice` settings object has `"autoSubmit": true`.

**Are you in shell mode?** The choice then makes no difference to sending. On Claude Code v2.1.333 or later, dictation in shell mode inserts the transcript and holds it until you press `Enter`, whether you use tap mode or have `autoSubmit` on.